**I enabled DPoP plus enterprise-managed authorization in the MCP Inspector. Shouldn't every request in the login be signed now?**

Only part of the flow is signed. DPoP gives you sender-constrained tokens; MCP defines it through an experimental extension, and the Inspector leaves it off by default and sets it per server. Enterprise-managed authorization has three steps: sign in at the enterprise IdP, exchange the sign-in for a grant called an ID-JAG, and redeem the ID-JAG at the resource authorization server.

With DPoP on:

- The IdP sign-in is not signed.
- The ID-JAG exchange is not signed.
- The ID-JAG redemption is signed.
- The resulting token is presented with DPoP proofs.

Missing proofs on the first two steps are the expected behavior and don't indicate a configuration mistake.